Ahead of a quarterly tooling review, a developer at a supermarket chain emails department heads to ask which Claude add-ons exist. The replies are incomplete, and add-ons that employees built for themselves never come up.

The Plugins API gives a Claude Enterprise organization that inventory directly. `GET /v1/organizations/plugins` lists plugins from the organization's marketplaces and from members' personal marketplaces, ordered by `created_at` descending so the newest come first. It requires an Enterprise Admin API key with the `read:plugins` scope.

In the Python SDK, iterating over the result fetches more pages as needed, so no paging code is required:

```python
client = anthropic.Anthropic()

plugins = client.organization.plugins.list(owner_type="organization", limit=20)

for plugin in plugins:
    print(f"{plugin.id}: {plugin.name}")
```

This call filters to organization-owned plugins, and `owner_type="user"` selects member-owned ones. The API is unavailable to Claude Platform (Claude Console) organizations and to organizations with HIPAA readiness enabled.